Guests on a podcast producer's booking site complain that they click to enter the recording session and then wait a long time. Some of them are based in China. The site embeds calls with the Zoom Meeting SDK Web.

The troubleshooting guide in the partner-built Zoom plugin names three causes of slow join time, each with its own remedy. If WebAssembly is not preloaded, two calls should run early, before the user clicks join:

```javascript
ZoomMtg.preLoadWasm();
ZoomMtg.prepareWebSDK();
```

For network latency, the guide suggests using the China CDN for China users, or self-hosting the assets with `assetPath`. For a large bundle, it recommends code splitting and lazy loading the SDK. The producer's developer starts with the preload calls, then looks at the CDN for the guests in China.